**`skills/oauth/references/granular-scopes.md` in the Zoom plugin**

The file `skills/oauth/references/granular-scopes.md` is a reference document inside the OAuth skill of the Zoom plugin, which lives at `partner-built/zoom-plugin` in Anthropic's knowledge-work-plugins GitHub repository. It consists of tables that pair each Zoom API endpoint with the granular OAuth scopes that endpoint needs, such as "Get a Managed Room" with `crc:read:room:admin`. At its top, the file credits Zoom's developer page https://developers.zoom.us/docs/integrations/oauth-scopes-granular/ as the origin of its content.